# Decision guide: organization-wide prompt caching policy in Claude Code

Claude Code sends the full conversation context with each API request, and prompt caching lets the API re-read the unchanged start of that request (the prefix) at the model's cached token rate. An administrator who wants to set caching policy for an organization works in the `env` block of managed settings, where two environment variables are available.

| Goal | Variable | Result |
| - | - | - |
| Stop caching | `DISABLE_PROMPT_CACHING` | Caching is off for all models |
| Control cache lifetime | `CLAUDE_CODE_PROMPT_CACHE_TTL` | Sets how long the main conversation's cache lasts |

**Choose `CLAUDE_CODE_PROMPT_CACHE_TTL` when timing is the issue.** TTL means time to live. A cache has a five-minute or one-hour lifetime, and once it expires, the next response can be slower and more expensive while the cache rebuilds. This variable leaves caching on and governs the lifetime for the main conversation. Subagents are outside the main conversation's TTL bucket: they get five minutes, even on a subscription, until a longer lifetime is chosen for them.

**Choose `DISABLE_PROMPT_CACHING` when caching itself must stop.** Setting it to `"1"` in managed settings disables caching across the entire organization. This is occasionally useful for debugging how caching behaves with a specific model or provider. The cost is that the API processes the whole history again on each turn.

**Background for the decision.** The claude.com blog post "Lessons from building Claude Code: Prompt caching is everything" lays out the design rationale for three Claude Code features: plan mode, deferred tool loading, and compaction.